**Q: We built on fast mode for Claude Opus 4.6 and figured it would stick around. Should we move? We'd also like to try fast mode with Opus 4.8 on Amazon Bedrock.**

Yes, move. Fast mode, the research preview for faster output token generation at premium pricing, was deprecated for Claude Opus 4.6 on May 28, 2026, with removal set for approximately 30 days later. The migration targets named at that time were fast mode for Claude Opus 4.8 or fast mode for Claude Opus 4.7.

Your Bedrock plan doesn't match the launch terms. Fast mode for Claude Opus 4.8 launched as a research preview on the Claude API only, even though the model itself is offered on Amazon Bedrock.